**Q: A teammate's older Python Agent SDK code registers a `PreToolUse` hook that only returns `{"continue_": True}`, next to a `can_use_tool` handler passed to `query()`. It looks pointless. Can I delete it?**

Check your SDK version first. On Python Agent SDK versions before 0.2.140, code that uses a `can_use_tool` handler with `query()` must also register a `PreToolUse` hook returning `{"continue_": True}`. The hook's purpose is to keep the input stream open for `can_use_tool`, the callback in `ClaudeAgentOptions` that allows or denies tool requests. The key is spelled `continue_`, with a trailing underscore.

That requirement applies only to versions earlier than 0.2.140. Keep the hook if your installed `claude-agent-sdk` is older than that, especially when the handler guards requests to run commands outside the sandbox.